# Design Note: What Claude Cowork Does When the Preferred Browser Is Unavailable

When a Team or Enterprise organization enables both browsers for Claude Cowork, each user has a preferred browser, chosen in Settings > Cowork, which Claude uses for web tasks. The options are the built-in browser and Claude in Chrome, the extension for the user's own Chrome browser.

## Availability conditions

The built-in browser is Claude's own. It needs no installation and opens in the Claude side panel inside the Cowork desktop app, and it works only while that app is open and online.

The preference carries over to sessions started on web and mobile, with a different requirement for each browser:

- **Built-in browser preferred:** the session uses it when the desktop app is open and online.
- **Claude in Chrome preferred:** the session uses the extension. It must be connected to a desktop, although the app doesn't have to be open.

## The fallback rule

If a task needs a browser and the preferred one isn't available, the wording of the request determines what happens next.

- **General request**, such as "use a browser to look up these prices": Claude tells the user the preferred browser is offline and continues with the other one.
- **Request naming a browser**, such as "use the built-in browser to look up these prices": Claude says that browser is unavailable and asks before using the other one.

In both cases the user is told about the problem, and Claude waits for an answer only when a browser was named.